A support engineer's colleagues use Claude in three different places: Claude Code, Claude Desktop and claude.ai. His server will pop up a short form in the middle of a tool call, and he needs to know where that form can be expected to appear.

The feature is MCP (Model Context Protocol) elicitation, and the elicitation reference of the `build-mcp-server` skill in Anthropic's `mcp-server-dev` plugin describes host support for it as very recent. It lists Claude Code as supporting elicitation since v2.1.76, in both `form` and `url` modes. Claude Desktop is listed as unconfirmed, "likely not yet or very recent". For claude.ai the status is unknown. Only Claude Code is confirmed in that list, so he cannot assume the form will show everywhere. The reference tells server authors to check the client's capability and keep a fallback.